**Four routes for controlling downloads from SSH and WSL sessions**

An administrator who wants to restrict the files that Claude Desktop users copy off an SSH host, or out of a WSL Code session, has four routes for delivering the setting. It can go in a device management profile or policy, in the Enterprise Admin Console, in the response from a bootstrap server, or in the app's own configuration window (version 5.11492.0 onward, with Code enabled). All four carry the same key, `remoteFileDownloads`. Versions of Claude Desktop before 5.1231.0 don't read its value and offer at most what `limited` allows.